**MCP specification release 2027-03-30**

The 2027-03-30 release is the next Model Context Protocol (MCP) specification release according to the MCP roadmap as updated on 2026-11-16. Its target date, March 30, 2027, replaced an earlier target of December 2026. It is the first release to follow MCP's six-month release cycle, and it draws on the planning that was completed in August 2026. The date is a target, since the roadmap reflects current thinking and makes no firm commitments.